**In my logs one Claude Managed Agents session flips between `running` and `idle` over and over. Bug?**

That pattern is normal. The lifecycle of a Claude Managed Agents session is written as:

```
rescheduling -> running <-> idle -> terminated
```

The two-way arrow sits between `running` and `idle`, the pair of statuses that a session alternates between. An `idle` agent switches to `running` when it receives a new event, does the work, and drops back to `idle` once it is done. A conversation with several rounds of input will therefore show the flip repeatedly.

`running` means that the agent is actively working. `idle` means that it has stopped and is awaiting input, and the `stop_reason` attached to it explains why it stopped.